**We kick people out of their sessions with a script. What event name should I search for afterward?**

Search for `org_user_trusted_devices_revoked`. In a Claude Enterprise (claude.ai) organization, every Admin API request that signs a member out everywhere and runs to completion is logged under that name. The Admin API sign-out is in beta and ends a member's sessions without removing them from the organization.

There is no separate event type for API calls. An owner who uses the **Sign out everywhere** action on the Members page produces the same event, so one search covers both routes. You will find the records in the audit log export, which owners download in claude.ai.